**Q: I'm nervous about letting an AI change my repo. Where do I actually get to check what Claude does in VS Code?**

The Claude Code VS Code extension gives you three checkpoints for your own review. Before any work starts, you can approve a plan, which Claude writes when the permission mode is set to Plan. During the work, you can review each edit as Claude proposes it, in a diff that opens in the editor when Claude asks permission to edit a text file. Afterward, you can read the changes by running **Claude Code: Review Session Changes** from the Command Palette.

If an edit went through and you want it gone, rewind your files to an earlier message in the conversation. Rewinding has limits: there are things it can't undo or can overwrite.